An administrator tries to move an engineer out of one Claude Enterprise group and into another through the Admin API, and both the removal and the addition come back 400. One explanation is that the identity provider owns those groups. In that case their membership is managed in the identity provider, and the change has to be made there. Retrieving each group shows whether this applies: a group provisioned by the identity provider reports `source_type` as `"scim"`, while one the API can modify reports `"direct"`.